**Using a gcloud access token to read a work item**

The output of `gcloud auth application-default print-access-token` serves as the bearer token when a self-hosted environment's work item is fetched through Google Cloud. Project and workspace IDs are part of the path rather than headers, while the version and beta values are sent as headers.

```bash
curl https://claude.googleapis.com/v1/projects/$ANTHROPIC_GOOGLE_CLOUD_PROJECT/locations/global/workspaces/$ANTHROPIC_GOOGLE_CLOUD_WORKSPACE_ID/invoke/v1/environments/$ENVIRONMENT_ID/work/$WORK_ID \
    -H 'anthropic-version: 2026-10-21' \
    -H 'anthropic-beta: managed-agents-2026-04-01' \
    -H "Authorization: Bearer $(gcloud auth application-default print-access-token)"
```

On Claude Models on Google Cloud (Anthropic managed), this request is the beta Get Work Item operation.